Shoppers on a used-car marketplace wait too long for Claude's summary of each listing. The developer's eval scores factual accuracy and tone and also logs cost and latency. While trying to speed things up, she keeps drifting into polishing the tone.

In a `/claude-api hillclimb` loop (run the eval, read failures, change the app, repeat), naming a goal stops that drift, because the goal sets three things. Choosing "cut latency" makes latency the primary target given each round to the analyzer, the step that reads transcripts and proposes changes. The stopping condition is then phrased against latency. Every other recorded metric becomes a guardrail.

Accuracy, tone and cost therefore must not regress outside noise, and the loop does not try to improve them. A faster variant whose tone score falls beyond noise violates a guardrail; one whose tone stays flat is acceptable.